Who on your team should ask Anthropic to review a connector for the **Continue with Claude** dialog box (beta)? Pick the person whose one Claude account has authority in both organizations involved. In the claude.ai organization that owns the listing, the account has to manage listings, which rules out claude.ai's Admin role and makes a custom role uncertain. For Team and Enterprise plans the roles to use are Owner and Primary owner. In the Claude Console organization, that same account needs the Admin role, which together with the listing role lets it find the connector and request the review.